**Most of my Claude Haiku 5.5 agent requests are tiny, yet a few huge ones seem to dominate spend. Is that plausible?**

Very. On Claude Haiku 5.5, a request whose prompt exceeds 100,000 tokens pays higher long context prices, and each request is priced for its own prompt length. Anthropic saw the same skew in its October 7, 2026 run of 79 scripted tasks on Claude Managed Agents. There, 87 requests, about 5% of the total, had prompts over 100,000 tokens and carried 73% of the model's cost. Viewed by task, eight long-context tasks held three quarters of the cost. Those costs are token costs at list prices with 5-minute prompt caching and exclude session runtime.